Managing who holds a Zoom role involves its own OAuth scopes, separate from those for editing the role. Giving someone a role corresponds to `role:write:member`, taking it away corresponds to `role:delete:member`, and seeing a role's members corresponds to `role:read:list_members`; `:admin` and `:master` forms exist for all three. The matching endpoints are Assign a role, Unassign a role and List members in a role, per the Zoom plugin's granular scopes reference in Anthropic's knowledge-work-plugins repository.